**Walkthrough: What Happens When a Vanta Compliance Test Fails**

Vanta's trust management platform runs tests on a customer's security controls. This walkthrough follows one failed test through Vanta's Claude-powered remediation system, which writes custom instructions for fixing the failure, as described in Vanta's Claude customer case study.

**Step 1: The test fails.** The failure prompts the system to generate fix instructions automatically.

**Step 2: The issue is analyzed.** The system uses Claude to analyze the compliance issue behind the failed test.

**Step 3: The cloud environment is determined.** The fix is tailored to the customer's cloud provider. This step traces back to one engineer's observation, recounted by Iccha Sethi, VP of Engineering at Vanta: “An engineer had a breakthrough insight: we already track which cloud provider each customer uses.” Vanta realized that this existing knowledge could be used to generate fitted templates or commands automatically.

**Step 4: The fix is produced.** The customer receives tailored step-by-step instructions, a code snippet, a solution template, or specific commands for the AWS CLI (the AWS command-line interface).

**Step 5: The customer applies it.** The output is meant to be implemented immediately to resolve the violation.

The case study presents these instructions as a competitive differentiator for Vanta and cites customer comments in support. Customers described the instructions as “the bees knees”, and one called them “significantly more intuitive”. Another said, “We selected Vanta over competitors because their generated remediation instructions are a huge timesaver and an invaluable tool for our team.”